After saving a change to Enterprise Admin Console settings, or to any group's policy, an administrator can see how many members have picked up the settings since then on the console's Claude Code page. For per-person detail, the Desktop usage page has a Team table with the time and Claude Code version of every member's most recent download within the selected period. These records prove receipt only, so whether hooks run needs a separate check. Both views depend on the switch **Report desktop usage to this organization** being on.